**Version, beta and workspace values when fetching a deployment**

The values `2026-10-21` and `managed-agents-2026-04-01` appear in every documented curl example for retrieving a Claude Managed Agents deployment (a configured instance of an agent, in beta). The date string is sent in the `anthropic-version` header, and the beta name goes in `anthropic-beta`, which takes an array of AnthropicBeta values. A workspace ID string can be passed in `anthropic-workspace-id`. The Claude API marks each of these headers as optional on Get Deployment, `GET /v1/deployments/{deployment_id}`.